# Questions and answers: accuracy and cost when picking a Claude model

**Can a published comparison tell me which Claude model fits my task?**
No. The differences among Claude's models in capability, speed, and cost are real, but your particular prompt was never part of any published comparison. Measure how often each model gets your own task right, and turn to cost only once you have those scores.

**How much accuracy is enough?**
That depends on the damage a single wrong answer does. The accuracy floor, which is the share of test cases a model must get right before you would ship it, goes up as mistakes get more expensive. Suppose one error reaches a client and costs $1,000. The floor then becomes 100%, and the model's price hardly matters.

**What am I billed for on the Claude API?**
Billing is by the token, a piece of the text that models process.

**Where do I find the billed token counts?**
Each Messages API response includes them, exactly, in its `usage` block. This illustration shows a Claude Sonnet 5 call:

```json
"usage": {
  "input_tokens": 780,
  "output_tokens": 41
}
```

**Would that same text also be 780 input tokens on Claude Haiku 4.5?**
Expect a lower count. A tokenizer is the part of a model that splits text into tokens. Claude Haiku 4.5 uses the previous tokenizer, whereas Claude Sonnet 5 and Claude Opus 5 use a newer one that turns the same text into approximately 30% more tokens. The exact number for Haiku 4.5 comes from running the call on that model and reading its own `usage` block.